Preserved thinking places two constraints on Claude Opus 5.6 and Claude Sonnet 5.6, neither of which has been observed directly yet. First, the prefix check, which confirms that the conversation ahead of a replayed thinking block hasn't been edited, runs for every account. Second, the thinking blocks these models produce function only in the account that produced them or in one linked to it.